# Checklist for operators upgrading hosted Claude Code past 2.1.236

Teams that launch Claude Code sessions for other people should confirm these four points when moving to version 2.1.236 (August 19, 2026) or later.

- [ ] **Shutdown by SIGTERM in print/SDK mode.** Two things stayed the same in 2.1.236: running commands are terminated, and the exit code is 143. One thing changed: Claude Code stopped recording an interrupted turn or synthetic tool denials on its way out. Update any tooling that identified a terminated run by those records, and rely on the exit code.

- [ ] **Wildcard read-deny rules on macOS.** If your sandbox configuration denies reads with a pattern such as `**/.env`, 2.1.236 made that pattern override an allowed read region, extend to everything inside a matched directory, and hold up when the denied file is renamed. Check whether any job was reading a matching file inside an allowed region, because the deny rule takes precedence there.

- [ ] **`Monitor` allow rules under auto mode.** Auto mode reviews commands with a classifier. From 2.1.236, allow rules for `Monitor` are put aside while it is active, so Monitor commands get the review that Bash commands get. Do not count on such a rule to skip review in auto mode.

- [ ] **Transcript directory name.** If your host assigns each session a config directory of its own, consider `CLAUDE_CODE_PROJECT_DIR_NAME`. This optional environment variable dates from 2.1.234 (August 17, 2026) and lets the host pick a short name for the per-project transcript directory.